# Questions about refusals, fallbacks and auto-resume in the Anthropic Python SDK

`BetaAutoResumeMiddleware` continues a turn that stopped early by sending further requests. These answers cover how it interacts with fallback models.

**Can I add `BetaRefusalFallbackMiddleware` to the same client?**
No, the two cannot be combined. With auto-resume, refusals are handled through the `fallbacks` request param, where it is available.

**Do fallbacks protect the entire turn?**
They do not. After a turn resumes, fallbacks are no longer tried.

**Why does my chat window show the same sentences twice?**
With auto-resume on, a fallback model begins the text over, so text that came before a `fallback` block may be repeated after it.

**How do I remove the duplicate?**
Watch for the `fallback` block. On its arrival, erase the text of the reply that you have displayed since the last tool result. Change only the display, and send the history back exactly as received.

**My loop over `text_stream` never sees that block. Why?**
`text_stream` omits it. Read the stream's events with `async for event in stream` to detect it.

**What does `usage` count when two models answered?**
Ordinarily it totals the whole turn. If more than one model served the turn, it covers the final model only, while `usage.iterations` accounts for all of them.

**Does the middleware reach batches?**
It does not apply to batches, to `count_tokens()`, or to requests that set `thread` themselves. Pass `resumption-2026-10-08` in `betas` if such a request needs that beta.